# How to move an agent past 200K tokens on Claude Opus 4.6 or Sonnet 4.6

These steps apply since Anthropic made the 1M-token context window generally available for Claude Opus 4.6 and Claude Sonnet 4.6.

1. **Send the longer request.** No beta header is required. Requests above 200K tokens work automatically.

2. **Leave existing header code alone if you prefer.** An integration that already sends the beta header needs no code changes, because the header is ignored.

3. **Plan around your normal throughput.** Anthropic said full rate limits apply at every context length, so the account's standard throughput covers the entire window.

4. **Choose a window size for the agent.** It need not be the full million. One customer quoted by Anthropic raised its Opus context window from 200k to 500k tokens and said the agent ran more efficiently and used fewer tokens overall, with "Less overhead, more focus on the goal at hand." That is one customer's report about its own agent.

5. **Look for work that compaction used to interrupt.** Compaction shrinks accumulated context, and details can be lost with it. Another quoted customer said Claude Code can burn 100K+ tokens searching Datadog, Braintrust, databases, and source code, after which compaction kicks in and details vanish. That customer described the new workflow this way: "With 1M context, I search, re-search, aggregate edge cases, and propose fixes — all in one window."